Payroll-prep, a skill in Anthropic's small-business plugin, tells Claude to compare each payroll run against the prior period and explain any move over 10%. Its example is a payroll that jumped USD 4,000: the owner should hear the reason from the skill rather than find it in the bank balance. Where cash data is available, Claude says whether the run clears. Where it is not, Claude says that plainly instead of implying things are fine.